Deciding on a browser call from Claude takes three details: which action it is, what input it carries, and which page it targets. In the beta browser toolset, the `confirm` approval callable reads these as `member`, `input` and `tab_url` in Python, or `member`, `input` and `tabURL` in TypeScript, where the URL may be absent (`None` or `undefined`). The object carrying them is `BetaConfirmContext`, found in `anthropic.tools.browser` for the Python SDK and `@anthropic-ai/sdk/helpers/beta/toolsets` for the TypeScript SDK.

```python
from anthropic.tools.browser import BetaConfirmContext

def confirm(context: BetaConfirmContext) -> bool:
    name = context.member
    details = context.input.to_dict()
    page = context.tab_url  # can be None
    ...
```